# Code review notes: field names in an EFS workspace creation change

A team is porting its provisioning service from Java to Go. The service uses the Claude Platform Admin API to create workspaces with Enterprise Frontier Safeguards (EFS), each linked to one customer who holds their own bucket. These are the reviewer's comments.

**Comment 1: casing was carried over from Java.** The Go code still uses `userProfileId` for the field that links the workspace to the customer. Go needs `UserProfileID`. The full mapping is:

| Field | Java | PHP | C# and Go |
| --- | --- | --- | --- |
| `user_profile_id` | `userProfileId` | `userProfileID` | `UserProfileID` |
| `safeguards_storage` | `safeguardsStorage` | `safeguardsStorage` | `SafeguardsStorage` |
| `transcripts_storage` | `transcriptsStorage` | `transcriptsStorage` | `TranscriptsStorage` |
| `external_key_id` | `externalKeyId` | `externalKeyID` | `ExternalKeyID` |

Java and PHP agree on the two storage names but differ on the ID suffix, `Id` in Java against `ID` in PHP.

**Comment 2: only one storage field is filled.** The change sets `SafeguardsStorage` and skips `TranscriptsStorage`. The customer's registered bucket goes in both.

**Comment 3: the key is treated as mandatory.** Provisioning aborts whenever a customer has no encryption key. Registering a customer's key is optional, so set `ExternalKeyID` only for customers whose key was registered.

**Comment 4: one response is unhandled.** When the call returns `baa_confirmation_required`, the workspace has to be created in the Claude Console. The service should flag that case for an Organization Admin to finish there.

**Comment 5: check the credential.** The call needs a credential that can attach storage.